**Q: `organization_not_eligible` on External Storage create. Meaning?**

It means External Storage isn't offered to your organization. The Claude API's Create External Storage endpoint, which is in beta and registers a bucket from your own cloud account, returns this code in `error.details.error_code` with HTTP status 400. Read the error's `message` next. It either names the kind of organization involved or, if it names no kind, tells you to contact your Anthropic account team. Don't confuse it with `grant_required`, another 400 code from the same endpoint, which means Anthropic has not approved External Storage for the organization, the Workspace or the bound user profile.